`recurrence` is a required enum in the NCR (nonconformance report) contract of the claude-for-manufacturing plugin. It judges whether an earlier fix held, based on the history search run when the NCR is written. The field takes one of four values:

- `first_occurrence`
- `recurrence_prior_capa_held`
- `recurrence_prior_capa_failed`
- `no_searchable_history`

CAPA in the two middle values stands for corrective and preventive action.